Which IDs work when an autonomous agent should use a Haiku or Sonnet model? For Haiku, write either the dated `claude-haiku-4-5-20251001` or `claude-haiku-5-5`. For Sonnet, the options run from `claude-sonnet-4-6` to `claude-sonnet-5`, `claude-sonnet-5-5` and `claude-sonnet-5-6`, none of which has a date suffix. All six are on the supported list for Claude Managed Agents (beta).